Readers of an interactive bedtime-story website wait in silence while Claude writes a whole chapter, so the developer fakes movement by revealing the finished text one word at a time on a timer. The initial wait stays just as long.

The Claude Messages API can deliver the reply while it is being produced. Adding `"stream": true` when creating a Message makes the response arrive incrementally as server-sent events (SSE):

```json
{
  "model": "claude-opus-5-6",
  "max_tokens": 1024,
  "stream": true,
  "messages": [{"role": "user", "content": "Write chapter one about a lost kite."}]
}
```

The events carry deltas, which are small updates to the response content. Text arrives this way, and so do tool use and thinking. The website can drop its timer and append each text delta to the page as it comes in.